A team deciding where its Claude Managed Agents (beta) agents and environments should be defined has two routes. If code must create them, as with `client.beta().agents().create(params)` in the Anthropic Rust SDK, that code should run during setup and save the resulting IDs. The recommended route is instead to describe each agent and environment in files under version control, then sync those files using `ant apply`.